**Inclusion proof endpoint for Anthropic's Access Transparency log: what parameters, and does the index start at 0 or 1?**

The endpoint, part of the Compliance API's transparency log (beta), is:

```text
GET /v1/compliance/transparency_log/inclusion?leaf_index={index}
```

It returns a Merkle inclusion proof, the hashes that tie one Access Transparency event to the log's latest signed checkpoint. It takes two parameters:

- `leaf_index` is a required integer, zero or greater, so 0 is valid. It is the event's position in the log: the `transparency_log_leaf_index` value that the Activity Feed served on the event.
- `organization_id` is an optional string.

Leaving out `leaf_index`, or sending anything other than a non-negative integer, such as `-1` or `4.5`, returns `400`.